**Q: A coworker told me the Data Engineering plugin on the Claude marketplace is just a handful of skills for writing DAGs. Is that all it has?**

No, it is broader than that. The Data Engineering plugin ships with more than 30 specialized skills, and developing DAGs (Apache Airflow's pipeline definitions) is only one of the areas they address. The others are data analysis, dbt integration, tracing data lineage, and deploying Airflow. So the same plugin that helps you write a pipeline also has skills for analyzing data, following where it flows, and handling Airflow deployment.